A hosting company for indie game studios sells them metered API access to Claude. When a new studio signs up, the developer wants Anthropic to see that studio's traffic as separate, so that a safety restriction on one studio need not land on the whole company.

User profiles on the Claude API do this. A user profile represents one end customer, and an enforcement action can apply to that profile alone. Because the studio is a company buying API access, `access_type` has to be sent as `passthrough`. With the Python SDK:

```python
client = anthropic.Anthropic()

profile = client.user_profiles.create(
    access_type="passthrough",
    external_user_details={"reference_id": "cust-8f2a1c", "country": "US"},
)

print(profile.id)
```

Here `reference_id` is the host's own identifier for the studio, and `country` is the studio's country. For a customer who simply uses the company's product, the profile type is `application`, the default, and `access_type` is left out.